The `user` role in a Compliance API remote session transcript (Claude Enterprise only) does not guarantee human authorship. That holds even for messages lacking a `delivery` object, the field that describes how a message reached a Claude Tag session outside a person's turn. Two cases can show up as `user` messages: posts an app makes through a person's Slack account, and Claude's answers from that person's own session.